The stakeholder-update skill, part of Anthropic's Product Management plugin, gives Claude a workflow of five steps. Claude first determines the update type, then determines the audience. Third, it pulls context from connected tools. The fourth step is generating the update itself, and the fifth is reviewing and delivering it. Type and audience are both settled by asking the user.